**Q: I'm budgeting engineering time. My notes list `bash` and `text_editor` under "Anthropic-hosted, no work needed" since we didn't design their schemas. Correct?**

Those notes need fixing. In the Claude API, tools are classified primarily by where their code runs, and who wrote the schema doesn't settle that. `bash` and `text_editor` have Anthropic-defined schemas, yet they are client tools, in the same category as the tools you define yourself. They run in your application.

Budget for the usual client tool handling: Claude responds with `stop_reason: "tool_use"` and one or more `tool_use` blocks, your code performs the operation, and you return a `tool_result`. The Anthropic-hosted category, server tools, includes `web_search`, `web_fetch`, `code_execution` and `tool_search`.